**`claude self-hosted-runner doctor`**

`claude self-hosted-runner doctor` gives guided diagnosis for a Claude Code self-hosted environment (public beta, Team and Enterprise plans). Run on the runner host, it starts an interactive Claude Code session with the runner's logs and state attached.

```bash
claude auth login
claude self-hosted-runner doctor
```

Signing in first lets the session query the environment, its runners and its queued sessions. Without that sign-in, for example on a host that authenticates with an API key, it is limited to the local health endpoint, metrics and the runner's log, and it reads the log only if the runner was started with `--log-file`.